Failure classes tell a developer why an attempt went wrong in an eval of a Claude-powered app. The runner, meaning the program that executes and grades test cases, tags each failed attempt as one of four kinds: a refusal, a harness or serving error, a timeout, or a genuine failure by the model. The tag is needed because the score column alone cannot separate these causes, and each one calls for different handling.